Translated captions fail now and then in an export company's calls with overseas distributors. The support analyst handling the tickets wants the log to show which pair of languages was involved each time.

The Zoom plugin's Windows Meeting SDK captions example (anthropics/knowledge-work-plugins) records that pair in `onLiveTranscriptionMsgError`, called when a translation error occurs. It receives two `ILiveTranscriptionLanguage*` arguments, the spoken language and the target transcript language, and logs each non-null one with `GetLanguageName()` through the wide-character stream `std::wcout`. A second handler, `onSpokenLanguageChanged`, logs the new spoken language with the same `GetLanguageName()` method, so the analyst can also see when the language changed.

```cpp
if (spokenLanguage) {
    std::wcout << L"  Spoken: " << spokenLanguage->GetLanguageName() << std::endl;
}
if (transcriptLanguage) {
    std::wcout << L"  Target: " << transcriptLanguage->GetLanguageName() << std::endl;
}
```